# Pull request description: move Claude streaming to async (Anthropic Java SDK)

**Summary.** Two endpoints now stream from the Claude API through `client.async()`, and the shared client gets an explicit stream executor.

**Client setup.** `streamHandlerExecutor` sets, for the whole client, the executor that runs async stream handlers:

```java
AnthropicClient client = AnthropicOkHttpClient.builder()
    .fromEnv()
    .streamHandlerExecutor(Executors.newFixedThreadPool(4))
    .build();
```

This pool is deliberately not given to `completionExecutor`, which starts async requests and processes responses. A stream holds its thread until it ends, so with one bounded pool behind both settings a few streams could use up the threads and hold back all other async calls.

**Debug endpoint.** It logs raw chunks and must surface failures, so it subscribes with a handler:

```java
client.async().messages().createStreaming(params).subscribe(new AsyncStreamResponse.Handler<>() {
    @Override
    public void onNext(RawMessageStreamEvent chunk) {
        IO.println(chunk);
    }

    @Override
    public void onComplete(Optional<Throwable> error) {
        if (error.isPresent()) {
            throw new RuntimeException(error.get());
        } else {
            IO.println("No more chunks!");
        }
    }
});
```

**Draft endpoint.** It prints text and needs the full `Message`, so it uses the `MessageAccumulator` helper:

```java
MessageAccumulator messageAccumulator = MessageAccumulator.create();

client.async().messages()
    .createStreaming(createParams)
    .subscribe(event -> messageAccumulator.accumulate(event).contentBlockDelta().stream()
        .flatMap(deltaEvent -> deltaEvent.delta().text().stream())
        .forEach(textDelta -> IO.print(textDelta.text())))
    .onCompleteFuture()
    .join();

Message message = messageAccumulator.message();
```

**Points for reviewers.**

- The accumulator follows its three stages in order: `create()` before the stream, `accumulate(event)` for every `RawMessageStreamEvent`, and `message()` at the end.
- The old `peek()` step is gone, since an async stream accumulates within the `subscribe()` lambda.
- `message()` is read only after `.onCompleteFuture().join()` returns.

**Out of scope.** An endpoint that builds a `BetaMessage` would use `BetaMessageAccumulator` the same way. The service compiles on JDK 25, hence `IO`; earlier JDKs need `System.out`.